Nine tool names with the suffix `_load` appear in a Claude marketplace listing for working with event data. They are `get_session_load`, `get_room_load`, `get_meeting_load`, `get_exhibitor_load`, `get_booth_load`, `get_attributevalue_load`, `get_attribute_load`, `get_attendee_load`, and `get_account_load`. These tools belong to the RainFocus connector, which lets users manage attendees, sessions, exhibitors, and meetings for RainFocus-powered events from Claude.